Removing engineers from the loop is not what the leading organizations are doing with AI coding agents, according to Anthropic. The company argued that the organizations pulling ahead keep their engineers involved and make those engineers' expertise count where it matters most. Anthropic set out this view in its January 21, 2026 article on agentic coding trends, "Eight trends defining how software gets built in 2026."